**`publish_completed`**

`publish_completed` is a boolean on the `org_library_submission_resolved` activity, which the Compliance API (`GET /v1/compliance/activities`) records for decisions on skill or plugin submissions to the organization library. It tells whether publication had completed when the record was written. If publication completed with the acceptance, there is one accepted record and the value is `true`. Otherwise the value is `false` and `published_plugin_version_id` is empty. Should publication complete later, a second accepted record with the same `library_submission_id` follows, with `publish_completed` set to `true`.